A vice president at a mid-sized drug company notices that four departments each compile their own summaries of public study records, and she wants one tool that serves all of them.

Claude's ClinicalTrials.gov connector, which reaches the NIH/NLM trial registry, covers these roles. Pharmaceutical and biotech companies use it to analyze competitor pipelines and benchmark study designs. Protocol writers and clinical operations teams benchmark endpoints (outcome measures), design eligibility criteria and estimate enrollment timelines. Regulatory affairs professionals verify trial registration compliance and find precedent trials. Medical affairs teams and health economists identify evidence gaps and support payer value dossiers.

On a Team or Enterprise plan, an organization Owner adds it from Admin settings > Connectors. Staff can then ask Claude questions such as: "Find all GLP-1 agonist trials for obesity. Who are the main sponsors and what endpoints are they measuring?"